Stage 3 of the attack-surface-analysis skill, in the Claude Security plugin for Claude Code, covers how non-default configuration combinations interact, and it receives what stage 2 learned. That includes where authentication is decided (a file:line per mechanism), the security enforcement points, and a state machine summary covering state variables and dispatch structure. The pin, the entry points, intended-early and unintended-early counts, summary numbers, and open items are passed along too. The early reachability audit puts all of this in a file named handoff.md.